**Worked example: four turns on Claude Sonnet 4.6, two prompt cache misses**

A developer runs a tutoring chat on `claude-sonnet-4-6` through the Claude API's Python SDK, with prompt caching in use. During one conversation she tries adaptive thinking and then changes her mind.

*Turn 1* uses extended thinking, which fixes a token budget for Claude's reasoning.

*Turn 2* is the migration. She removes the budget and sends `thinking={"type": "adaptive"}` with `output_config={"effort": "high"}`. This request misses the cache, because the thinking settings count as part of the cached prompt and they have just changed.

*Turn 3* is the rollback. She waits until the assistant's second turn is complete, since the budget has to be restored between turns, and then sends the original form:

```python
response = client.messages.create(
    model="claude-sonnet-4-6",
    max_tokens=16000,
    thinking={"type": "enabled", "budget_tokens": 10000},
    messages=messages,
)
```

Here `messages` holds the conversation so far plus the student's new question. The call succeeds, because Claude Sonnet 4.6 still accepts `"enabled"` even though extended thinking is deprecated on it. It also misses the cache, for the same reason that turn 2 did.

*Turn 4* repeats the settings from turn 3, so the thinking configuration introduces no further change.

The round trip therefore produces one miss in each direction: one on the request after adopting adaptive thinking and one on the request after restoring `budget_tokens`. With `claude-opus-4-6` in the `model` field, the sequence plays out the same way, because Claude Opus 4.6 also keeps accepting a budget under the same deprecation.